**What if a guard hook can't start on the remote host?**

*Q: We use a plugin's `PreToolUse` hook to vet tool calls. In an SSH remote session from Claude Desktop, if the script can't launch on the host, Claude gets blocked, I assume?*

A: The default is the opposite: when a hook can't start on the host, the action proceeds. To have it stopped, configure the hook as described in Anthropic's "Block the action when a hook fails" instructions.

For a `PreToolUse` hook, the session reports the problem the first time only, with `A hook of the "<plugin>" plugin gave no usable answer, so it didn't check this action.` Later failures bring no repeat of it. More broadly, plugin hooks aren't guaranteed to run on a host, and some sessions start without them.